An architect at an online furniture retailer is estimating the operations work for an agent that cleans up product catalog files. She needs to know which pieces her team would run and which Anthropic would run.

Claude Managed Agents offers three hosting options. They differ in who hosts the sandboxes (isolated workspaces where tools run), the service (API, agent loop, and storage), and the model.

With cloud sandboxes, the default, Anthropic hosts all three. With self-hosted sandboxes, the retailer hosts the sandboxes, and Anthropic keeps the service and the model. With self-hosted Managed Agents, the retailer hosts both sandboxes and service, and the model runs at Anthropic or at a provider the retailer chooses.

Only the last option lets her pick the model provider, and it requires access requested through an Anthropic account team.